Setup, a component of an MCP tunnel install in Claude Enterprise, saves the tunnel's domain and ID the first time it runs. It has no way to check the domain, so a wrong one can be saved. Correcting either value follows a fixed order: edit the wrong value, get credentials for the correct tunnel where they're needed, and then deploy the correct value. On a research preview tunnel, these steps apply only on release 3.0.0 or later.